A `schema_enforcement_failed` case belongs in any Claude Messages API `stop_reason` handler whose default branch accepts unlisted values as complete responses, provided the application uses structured outputs or strict tools. The value, which models later than Claude 5.5 can return in rare cases, means the output doesn't match your schema, so the response is discarded and its tool calls are not run. This Python excerpt omits the cases for other stop reasons.

```python
def handle_response(response):
    match response.stop_reason:
        case "schema_enforcement_failed":
            return None  # discard; run no tool calls
        case _:
            return next(
                (block.text for block in response.content if block.type == "text"),
                "",
            )
```